On a coding bootcamp's practice site, a student submits a project and the grader starts job 12. The app tells Claude that the job is running, Claude's response comes back empty, and the app leaves it out of `messages`. The tests then finish.

The last `user` message still contains the async call's first running result, and a Claude API message allows one result per call. The app therefore swaps that block for the final result, keeping the job ID:

```json
{
  "role": "user",
  "content": [
    {
      "type": "tool_result",
      "tool_use_id": "toolu_01",
      "content": "Job 12: 227 passed, 1 failed: test_login"
    }
  ]
}
```

One more step applies if the conversation lives on a message thread. There, a later request can't alter an earlier message, so the app makes the edit in its own copy and replays the conversation in a new thread.